Managing inventory across locations, creating discount codes, reviewing orders and customer details, and pulling analytics on store performance are four tasks that the owner of an existing Shopify store can carry out from Claude. The condition is that the store gets connected first. These capabilities are described in the Claude marketplace listing for the Shopify plugin, also called Shopify for Claude.